**Q: The SSH check for the Claude Desktop older-servers change threw `REMOTE HOST IDENTIFICATION HAS CHANGED`. I always just delete the saved key when I see that. Any reason not to?**

```bash
ssh -o "KexAlgorithms=-diffie-hellman-*,mlkem*,sntrup*" -o "HostKeyAlgorithms=-ssh-dss*,ssh-rsa*" -p 22 git.example.com
```

Yes, so find out the cause first. The warning can appear after a host key is added to the server, but it can also mean that someone is intercepting the connection. Ask whether anybody recently added a host key. If nobody did, don't remove or trust any keys, and contact your security team. If someone did, compare the warning's fingerprint with the one on the server itself before removing anything. This applies to Claude for Government and Claude Desktop on third-party (3P).